**We're about to serve many customers from one Claude Agent SDK service. Are the default `query()` options enough to keep tenants separate?**

No, don't rely on them for multi-tenant isolation. Several inputs are read regardless of `settingSources` (`setting_sources` in Python), so an SDK process can pick up host-level configuration and per-directory memory. For a multi-tenant deployment, do all three of the following:

1. Run each tenant in its own filesystem.
2. Set `settingSources: []`.
3. Set `CLAUDE_CODE_DISABLE_AUTO_MEMORY=1` in `env`.

One input remains after that. Server-managed settings, which an Owner in your Claude organization controls, are fetched when the process authenticates with an organization credential, and filesystem isolation does not remove them.